**Fetch (MCP reference server)**

Fetch is a current official reference server for the Model Context Protocol (MCP). It does two jobs: it fetches web content, and it converts that content for efficient use by a Large Language Model (LLM). Like the other reference servers, it demonstrates core MCP features and SDK usage. The Fetch source code is in `src/fetch` in the `modelcontextprotocol/servers` GitHub repository.